A session running in a self-hosted environment on Claude Platform on AWS can still be stopped after all write routes under `/v1/sessions` have been blocked. Blocking those routes means an IAM deny on `DeleteSession`, `ArchiveSession`, `UpdateSession` and `CreateSession`. The ability to stop the session survives because it comes from an action outside that list, one meant for principals that run self-hosted environment workers: `ProcessEnvironmentWork`.